**Our team is used to typing `/ship` for our own custom command. Is renaming it really the only way to get it working in Claude Code again?**

It isn't. If you already have a skill or command called `/ship` or `/steward`, you can keep the name and turn off the built-in versions in three steps:

1. Remove any `skillOverrides` entry that turns off your own command, such as `"ship": "off"`.
2. Turn off the built-in commands in settings. Set `"ship-local": "off"` under `skillOverrides` for `/ship` only (v2.1.333 or later), or set the `CLAUDE_CODE_DISABLE_SHIP` environment variable to `"1"` for both `/ship` and `/steward` (v2.1.331 or later).
3. Restart Claude Code.

Afterward, type `/` at the Claude Code prompt to see whether your command is listed.